The wiki build in the knowledge-wiki quickstart (anthropics/claude-quickstarts) is one Claude Managed Agents session running one dynamic workflow, and that workflow is described in one message. It proceeds in stages. First, each batch of documents goes to an extractor. Next, a resolver works the top gaps that the extractors flagged. Consolidation comes last: analyzers check what was filed against the documents, and an organizer tidies the whole wiki, which is plain markdown in a memory store.